**What happens to running processes when you leave Claude Code**

To keep a background task such as a development server alive after you step away from a Claude Code session, background the session rather than exiting, and the task continues inside that background session. Exiting ends it, because Claude Code automatically cleans up background tasks at exit. Detaching a process from the task's shell with `setsid` or `timeout` doesn't save it on macOS or Linux. It is stopped along with the task, whether that happens at exit or because you stopped the task with `/tasks`.